**A shell command printed a database credential into my Claude conversation, and Claude quoted it later. It has to be deleted. Is fixing the first occurrence enough?**

No, remove every copy. Safety and privacy outrank keeping thinking valid, even on models with preserved thinking such as Claude Opus 5.6, where earlier messages normally stay untouched.

1. Take the credential out of the message where it first appeared.
2. Take it out of each later message and summary that repeats it, including Claude's quote.
3. If a compaction block (the summary the API returns from on-demand compaction) holds it, delete that block and start from a summary of your own.
4. Delete all `thinking` and `redacted_thinking` blocks after the first appearance, because any of them can repeat the text.

The conversation then continues without that reasoning.